**Letting viewers save a file from a published Claude Code page**

Suppose Claude Code publishes a dashboard to claude.ai, and you want people who open it to be able to save a file that the page produces. Pages of this kind, called artifacts, are restricted by a Content Security Policy, and offering a file download is handled through a declaration that Claude makes for the page. What Claude declares is the downloads capability.